# Worked example: public web pages without open commands in Claude Desktop on 3P

An IT team running Claude Desktop on 3P (third-party deployments) wants chats and tasks to read public web pages while commands stay closed. The key is `allowedEgressHosts`, an array of objects available since 1.2581.0 that lists hosts for chats, tasks and Code's sandbox. Before version 19.28495.0 its name is `coworkEgressAllowedHosts`, and later versions read both names. An empty list allows no hosts, and unset usually allows none.

```json
"allowedEgressHosts": [
  {"host": "*", "tools": ["WebFetch"]},
  {"host": "none.invalid"}
]
```

The first entry opens public pages to web fetch in tasks and chats. On its own, with no plain entry, it leaves the rest unset, and older apps and terminal Claude Code see the list as empty or unset. The team adds `none.invalid` so that the rest is not unset. The built-in browser follows a separate rule: an empty list limits it, and so does any plain entry other than `*`.

When a task then wants a page, Claude asks first if the user did not name the page, no search found it, and no page of the same site linked to it. In **Auto** a safety check judges the page, and in **Skip all approvals** nobody is asked. Pages of a host that another entry names open without a question. Private addresses are refused, but behind a proxy the proxy can decide.

The list leaves several paths untouched. Web fetch in Code is not limited to it; web search, models, MCP servers and EDR are not covered; and a plugin's command-line tools can still reach the hosts that the plugin lists.